**Q: Since adding a JSON schema, my streamed replies arrive in bursts with long silences between. Is the connection stalling?**

That pattern is expected. Claude API structured outputs, which hold a response to a JSON schema, work with streaming but stream in larger pieces. During a long pause, the pings on the stream can be 30 seconds apart.

The practical risk is an idle timeout on your side that gives up during one of those gaps. A client that aborts after 15 seconds without data, for example, could cut off a healthy stream. Set idle timeouts to leave room for a 30-second gap between pings. If the stream carries tool calls, wait for `message_stop` and `stop_reason: "tool_use"` before running them.